Length determines where a progress update lands on Claude Sonnet 5.6. An interface that renders only `text` blocks displayed the model's between-tool-call updates on Claude Haiku 4.5, Haiku 5.5, Sonnet 4, Sonnet 4.5, Sonnet 4.6 and Sonnet 5. After migration, updates that run past a sentence or two vanish from it. Interfaces that relied on `thinking: {"type": "between_tools"}` with Claude Sonnet 5.5 lose their updates too. In the Messages API, Sonnet 5.6 sends those longer updates in `thinking` blocks, which by default contain a signature and no text.